A shift supervisor notices that yesterday's report advised isolating the top downtime machine, while last week's report on a different machine gave no such advice. He asks what triggers it.

On the short Operations page from the morning-plant-pulse skill in the Claude for Manufacturing plugin, lockout appears in the machine decision, the item under "Today's decisions" for the worst asset by downtime month to date. It appears in these cases:

- the asset is on the lockout list
- the asset is under repair
- its records show a repeat failure or a seizure, and it has not been diagnosed since

Lockout advice comes with the sentence "Precaution, not a finding: …", which appears only with that advice. To understand yesterday's entry, the supervisor checks the lockout list, the repair status, and whether a diagnosis followed the repeat failure or seizure.